`SpendLimitAutoRaiseRevertsTo` is a type in the Claude platform's organization API that describes what happens when an automatic raise on a member's per-user spend limit is reverted.

```
SpendLimitAutoRaiseRevertsTo = SpendLimitAutoRaiseRevertsToAmount or SpendLimitAutoRaiseRevertsToInherited
```

With `SpendLimitAutoRaiseRevertsToAmount`, the revert restores the member's earlier per-user amount. With `SpendLimitAutoRaiseRevertsToInherited`, the revert removes the limit so that an inherited one applies again.